**If a program says it's under the GPL but gives no version number, I have to use the newest one, right?**

No. Section 14 of the GNU General Public License v3.0 (GPLv3) says that when a program does not specify a version number of the GPL, you may choose any version ever published by the Free Software Foundation. A different rule covers programs that name a numbered version followed by the words "or any later version". In that case you have the option of following the terms and conditions of either that numbered version or any later version the Free Software Foundation publishes. Both rules are part of the GPLv3 text reproduced in THIRD_PARTY_NOTICES.md in the anthropics/skills repository, where the license is included for FFmpeg 7.0.2.